**Claude in Chrome side panel: now a Claude Cowork session**

The Claude in Chrome side panel is now a Claude Cowork session, according to an entry in Anthropic's Claude changelog. A user who opens the side panel is in a Cowork session from that point. The change means that browser conversations are saved to history, can use the user's skills and connectors, and can continue in the Claude apps.